Both the definition of a Skill and the data from executing it are retained by Anthropic when an application uses Agent Skills through the Claude API. The rule that applies to each is Anthropic's standard data retention policy. An organization's arrangement for zero retention makes no difference to these two categories, because Agent Skills sit outside Zero Data Retention (ZDR) arrangements.